The morning-note skill is one of the skills in the earnings-reviewer agent plugin, published in Anthropic's GitHub repository anthropics/financial-services at `plugins/agent-plugins/earnings-reviewer/skills/morning-note/SKILL.md`. It drafts concise morning meeting notes that summarize overnight developments, trade ideas and key events for coverage stocks, meaning the companies an analyst follows. Its description says it is designed for the 7am morning meeting format, which it characterizes as "tight, opinionated, actionable."